Tracing a Compliance API remote session (a Cowork session in an Anthropic-managed cloud environment) back to the scheduled task that launched it relies on an ID beginning with `trig_`. Two cautions apply. An ID may refer to a task that is gone by now, and a missing ID shows only that none was recorded, not that no task started or ran in the session. In the results of `GET /v1/compliance/apps/sessions/remote`, this value is `scheduled_task_id`.